The mcp-builder skill from Anthropic ends its research and planning phase for an MCP (Model Context Protocol) server with a step called Plan Your Implementation. First comes understanding the API: reviewing the service's API documentation to identify key endpoints, authentication requirements and data models, using web search and WebFetch as needed. Tool selection follows, where the skill says to prioritize comprehensive API coverage and to list the endpoints to implement, starting with the most common operations.